Double URL-encoding is required for Zoom meeting UUIDs that begin with `/` or contain `//` when they go into a REST API path. The `build-zoom-rest-api-app` skill in the partner-built Zoom plugin (anthropics/knowledge-work-plugins) shows it with the example UUID `/abc==`, whose single encoding is `%2Fabc%3D%3D` and whose double encoding, the form to use, is `%252Fabc%253D%253D`.

```javascript
const uuid = '/abc==';
const encoded = encodeURIComponent(encodeURIComponent(uuid));
const url = `https://api.zoom.us/v2/meetings/${encoded}`;
```